**Q: I'm new to managing engineers, and my boss wants our whole development process rebuilt around AI. Where does Anthropic suggest starting?**

Anthropic addressed this in "The path to an AI-native SDLC: where and how to start", a Claude Code article dated December 17, 2026. SDLC stands for software development life cycle. The article covers the prerequisites and gives three steps for getting started:

1. Agree on targets.
2. Find your biggest bottleneck.
3. Fix it with one team.

The first fix, in other words, is scoped to a single team and aimed at the largest bottleneck. For a stage-by-stage treatment of transforming the development lifecycle with AI, Anthropic has a separate article, "The AI-native SDLC playbook", dated August 21, 2026.